The `values.yaml` file for installing a Claude Enterprise MCP tunnel with Helm records the tunnel ID, the tunnel domain, the routes to your servers, and the names of Kubernetes Secrets. No token goes in it. If you are keeping an existing install, create the file in a new directory so that the older install keeps its own files.

```yaml
tunnel:
  id: tnl_01...
  domain: abc123.tunnel.anthropic.com
  connectTokenSecret: tunnel-connect
certificates:
  setupTokenSecret: tunnel-setup
gateway:
  config:
    routes:
      docs: http://docs-mcp.example.corp:8080
      search: http://10.0.12.7:9000
```